**Advice column: "Should my 'keep going' button refill the budget?"**

*I run a research assistant on `claude-sonnet-5-5` through the Claude API, using the task budgets beta (header `task-budgets-2026-03-13`). Long jobs often end with a progress report instead of a finished answer. I want a button that lets users resume. What happens to the budget when they press it?*

The progress report is the feature doing its job. A task budget is an advisory token allowance for one agentic turn. As `claude-sonnet-5-5` nears the limit, it uses a countdown to prioritize and then wraps up gracefully by summarizing findings or reporting progress, rather than breaking off mid-action.

What the button does depends on the message that it sends. After the model has ended its turn, this message opens a new turn with a fresh budget, because it has no tool results:

```json
{ "role": "user", "content": "Continue." }
```

The outcome differs when a user types something while a tool call is pending and your client attaches the text to the result. A user message containing `tool_result` blocks continues the existing turn, with or without extra text, so no fresh budget arrives.

Expect one limit on the refill. Today the countdown still counts history from earlier turns while that history remains in the context.

Server-side compaction, which summarizes earlier conversation, affects this. Tokens from before the current turn do not count against its budget, even when a compaction at the start of the turn summarizes them. Today, though, that exclusion applies only to the budget carried across a server-side compaction. Earlier history that stays in the context still counts.